**How to answer a paused tool call in Claude Managed Agents**

A tool call in a Claude Managed Agents session can wait for your approval for two reasons. Its permission policy may be `always_ask`, or its policy may be `auto` and the server, having evaluated the call, reached no determination. The `auto` pause behaves exactly like the `always_ask` one, so a single handler covers both.

1. **Check the event.** The triggering tool-use event carries `evaluated_permission`, the outcome of the permission check. Respond only when it is `"ask"`. A confirmation for any other event gets a 400, and that includes a call that the server denied under `auto`.

2. **Approve or reject.** Send a `user.tool_confirmation` event whose `tool_use_id` is the ID of the triggering event (`sevt_...`). To let the call proceed:

```json
{ "type": "user.tool_confirmation", "tool_use_id": "sevt_abc123", "result": "allow" }
```

To refuse it:

```json
{ "type": "user.tool_confirmation", "tool_use_id": "sevt_def456", "result": "deny", "deny_message": "Read .env.example instead" }
```

3. **Explain a refusal when you can.** The `deny_message` field is optional. When present, it is handed to the agent as the result of the rejected tool call, which lets the agent change course, here by opening `.env.example`.

4. **Allow for async tools.** Ordinarily the session emits `session.status_idle` when it pauses. With async tools, just the call that asks for confirmation waits, and that idle event might never arrive. A handler that acts only after seeing `session.status_idle` could leave such a call unanswered.